Every monthly newsletter that a credit union's agent drafts must meet the same house standards, and the developer has been pasting that long text into each job's payload.

The standards belong in the `rubric` field of the `user.define_outcome` event in Claude Managed Agents (beta). The field is required. It holds Markdown with explicit criteria that can each be graded independently, such as "opens with a summary of under 50 words". It takes two forms, inline text or an uploaded file, shown in Python:

```python
inline_rubric = {"type": "text", "content": RUBRIC_MD}

rubric = client.files.upload(...)
file_rubric = {"type": "file", "file_id": rubric.id}
```

Since the standards rarely change, the file form suits this product. The developer uploads the Markdown once with `client.files.upload(...)`, stores the file ID, and references it in every session's outcome.